**Sorry if this is basic! Are the SMTP username and password mandatory on a self-hosted Claude Managed Agents server? I have a username from IT, but the password hasn't come yet.**

Neither is mandatory. The required email settings are `mail.host`, `mail.from` and `mail.recipients`. Leaving both `mail.username` and `mail.password` unset is a valid configuration, and it's the right one when the SMTP server needs no sign-in.

What you shouldn't do is enter the username now and the password later. With just one of the pair, the server can't send email, and under some conditions, which the risk detection settings describe, it doesn't start either. Wait until you have both. Then put `username` under `mail` in the settings file and supply the password as the environment variable `CMA_MAIL__PASSWORD`.